**`age`, the archive and `pg_dump`: who needs which**

`age` is an encryption tool that the backup commands of a self-hosted Claude Managed Agents upgrade rely on, and version 1.4.0 is the minimum. It has to be on the machine from which the upgrade is run, next to the new release's `.tar.gz` archive. Those two requirements hold for Docker Compose and for Kubernetes. A third, `pg_dump`, is required when the deployment is on Kubernetes.